Conversation history on Claude Platform on AWS, read through routes such as `GET /v1/sessions/{id}/events` and `GET /v1/sessions/{id}/events/stream`, sits behind the same IAM action as session metadata. That action also opens session resources and session threads, down to `GET /v1/sessions/{id}/threads/{id}/events` and `GET /v1/sessions/{id}/threads/{id}/stream`. Four managed policies grant it: `AnthropicSelfHostedEnvironmentAccess` explicitly, and `AnthropicReadOnlyAccess`, `AnthropicInferenceAccess` and `AnthropicLimitedAccess` by `Get*` wildcard. Its name is `GetSession`.